**Making Claude ask before it sends or changes Gmail messages**

A new Claude conversation can begin in **Auto**, a mode in which the Gmail connector's changes may go through without a prompt. If you'd rather approve each change, switch to **Manual**, labeled **Manually approve** in some places. The option lives under the **+** button in Claude for iOS and Android. The setting to look for is called **Permission mode**, and it applies only if your message box has it.